**Q: I'm a little nervous about handing big jobs to the merged Claude app. I've heard it acts on its own by default and you have to opt in to being asked. True?**

It works the other way around. In the unified Claude app that Anthropic announced on September 16, 2026, which merges Claude Cowork and chat, Claude asks before taking an action by default. The more hands-off behavior is the one you opt into: you can turn on a setting that lets Claude keep working and check in only when something needs a closer look. How Claude checks in is your choice, and Anthropic states, "You keep the final say."